A developer maintains a warehouse scheduling service that calls the Claude API once to summarize each shift. Starting the service locally means bringing up a database, a queue and two mock systems. All the developer wants to know is how long that one summary request takes, and so far the method has been stopwatch code sprinkled through the whole stack.

The Claude API skill's `/claude-api latency-optimize` workflow, which cuts time per completed task, includes a script for this case: `latency_probe.py`. It times one request shape without running the application, so the scheduling service can stay switched off.

The workflow's ground rules still apply to such timings. Nothing billed runs without the user's yes. The current setup is timed beside any change within one run, from the same client, because latency varies with traffic load and time of day.